**Briefing: Why Agentic Coding Shortens Development Timelines**

*Subject.* Anthropic's article on the key benefits of agentic coding claims large speed gains. Agentic coding means that AI agents such as Claude Code execute entire development tasks autonomously.

*Reported evidence.* Augment Code, which uses Claude on Google Cloud's Vertex AI, documented one enterprise customer finishing a project in two weeks. That customer's CTO had estimated four to eight months with traditional development. The comparison covers a single customer, and the longer figure is an estimate. Guy Gur-Ari, Chief Scientist at Augment Code, said: "Tasks that would take weeks for a developer to learn can now be completed in a day or two."

*Proposed cause.* Anthropic attributes the acceleration to eliminating cognitive overhead in complex codebases, meaning the hours spent tracing function calls, understanding data flow and mapping dependencies before any change is made. A simple feature might touch dozens of files: the API endpoint, data models, validation logic, database queries, frontend components and tests. Agents, the article says, trace a user action from the frontend through API layers to database queries and back. They identify every place where a data structure change must propagate and understand which tests need updating when an API contract changes. Investigation that takes a developer hours takes an agent minutes, in Anthropic's account.

*Consequences for planning.* The article argues that the compound effect changes project economics. Work once judged too expensive becomes feasible, and technical debt that would take months gets resolved incrementally. Teams can iterate faster, experiment more and respond to user feedback immediately, instead of planning sprints around implementation capacity.